Every Monday, the IT lead at an architecture firm opens the Claude Enterprise admin screens and copies the "passed out of counted" figure into a slide. A developer wants to automate that chore and finds no such number in the API output.

The Compliance API Security posture endpoint, `GET /v1/compliance/organizations/{organization_id}/security_posture`, returns no score and no counts, overall or by group. The caller derives them from the `controls` entries. To count as the Security posture page's summary line does, passed means entries rated `passed`. The total covers ratings `passed`, `failed` and `not_attested`, minus entries whose `status` is `attestation_not_enabled`. Entries rated `descriptive` belong to neither number.

```python
def summarize(body):
    controls = body["controls"]
    passed = sum(c["rating"] == "passed" for c in controls)
    total = sum(
        c["rating"] in ("passed", "failed", "not_attested")
        and c["status"] != "attestation_not_enabled"
        for c in controls
    )
    return passed, total
```

The result can still differ from the page's figure, for example because the response omits some controls that the page counts.